Ben, a freelance developer, has been asked to quote on a custom video layout for a client's Zoom webinar-style show. Short snippets have given him the idea, but he wants a complete project to read and the official documentation to check details against.

The Zoom plugin in Anthropic's knowledge-work-plugins repository ends its immersive-mode example with pointers to both. Immersive mode is the Zoom Apps SDK Layers API feature that replaces the standard gallery view with a layout the app controls. The sample app it names is `zoom/zoomapps-customlayout-js` on GitHub, at https://github.com/zoom/zoomapps-customlayout-js. The Layers docs it names are at https://developers.zoom.us/docs/zoom-apps/guides/layers-api/. The plugin also links its own Layers API reference file, `references/layers-api.md`, which holds the full `drawWebView` details and covers webview communication.